`anthropic` is the gem name under which the Anthropic SDK for Ruby is published on RubyGems, the package registry for Ruby. The gem's page is at rubygems.org/gems/anthropic. Installing this gem gives a Ruby application access to the Claude API, and the same word appears both in the Gemfile entry and in the `require` statement that loads the SDK:

```ruby
# Gemfile
gem "anthropic", "~> 2.25.0"
```

```ruby
require "anthropic"
```